**The RavenDB plugin for Claude: what it is and what it inspects**

RavenDB has a plugin in the Claude marketplace, listed at claude.com/marketplace/plugins/ravendb with the one-line summary "Read-only MCP diagnostics server for RavenDB." MCP is the Model Context Protocol, through which a server offers tools that an AI agent can call. The longer description in the listing adds that the server is local and that it supplies 21 tools, every one of them read-only.

The server works against a RavenDB cluster. According to the listing, the user points it at a cluster, and the AI agent can then inspect six kinds of state:

1. cluster state
2. database state
3. index state
4. task state
5. storage state
6. performance state

Three more kinds of material sit alongside these: logs, support packages, and read-only data. Together, the six kinds of state and the three additional kinds of material make up the scope that the listing gives for the plugin's 21 tools.

The term "read-only" recurs in the description. It is applied to the server as a whole, to the data that the agent can reach, and to the tools themselves. The listing presents the plugin as a diagnostics server, meaning that the agent's role is to examine the condition of a RavenDB cluster, and none of the 21 tools is described as changing it.